**Seeing who is close to their cap**

Rosa runs IT finance at a logistics company on Claude Enterprise. Every Friday, team leads ask her how much each person may spend on Claude and how much they have already used, and she has been compiling the answer by hand.

The Claude API answers both questions in one call. List Effective Spend Limits, `GET /v1/organizations/spend_limits/effective`, lists each organization member's effective spend limit next to their period-to-date spend, meaning what they have spent so far in the current period.

```bash
curl https://api.anthropic.com/v1/organizations/spend_limits/effective \
    -H 'anthropic-version: 2026-10-21' \
    -H "Authorization: Bearer $ANTHROPIC_API_KEY"
```

The organization type matters. The endpoint is supported for Claude Enterprise organizations only. A sister company that uses a Claude Console organization could not use it for the same report.